**Once a policy is written as a skill, Claude has to follow it, right? So I can treat that as enforced?**

No. Anthropic's AI-native SDLC playbook calls a skill a control, "though an advisory one." It makes Claude likely to apply the policy while the code is being written, but nothing forces a session to comply. If a policy must always hold, the playbook says to put something deterministic behind the skill. That can be a hook that blocks the action, or a review pass that checks the policy again at the PR. The playbook sums up the division this way: "The skill makes violations rare and the hook makes them close to impossible."